# Integrator's briefing: messages, telemetry and MCP skills in Claude Code 2.1.332

Developers who drive Claude Code from the SDK or `claude -p`, who collect its OpenTelemetry data, or who run MCP servers should know three changes from version 2.1.332 (November 25, 2026).

### Whose words is a mid-turn message?

A host program can send a message while a turn is in progress. The release changed such messages, in the SDK and `claude -p`, to count as the user's in environments where feature flags aren't fetched. Clouds are one example, and running with telemetry off is another. The rule holds from Opus 4.8 on.

Suppose your host forwards a build system's status text into a running turn on Opus 4.8 in such an environment. That text did not come from the user, so mark it as relayed:

```text
isSynthetic: true
```

### What telemetry records of Claude's messages

Claude can send text through SendUserMessage or through Cowork's message tool. What OpenTelemetry shows of it depends on response logging, enabled with `OTEL_LOG_ASSISTANT_RESPONSES=1`.

| Response logging | `tool_input` | `assistant_response` event for that text |
|---|---|---|
| Off | Only the length of the text | Not emitted |
| On | Not limited to the length | Emitted (added in 2.1.332) |

### Skills delivered over MCP

MCP servers became a source of skills in this release, in beta. Users find them in the `/` menu written as `server:skill`. Skills from elsewhere were not renamed, so instructions that refer to existing skill names stay correct.